**Anatomy of a segment prompt in QuickDesign**

The `narrative-arc.md` reference of the QuickDesign skill, published in the anthropics/claude-plugins-community repository, describes what belongs in the prompt for each segment of a multi-segment video. It is written around Seedance, a video model that the QuickDesign CLI offers as Seedance 2.0. Two parts are required and one is ruled out.

The first required part is the action line, a prescriptive sentence naming the segment's beat, or its step in the storyline. A prompt carries exactly one. It must describe something specific enough for Seedance to render, and tying the movement to a moment in the clip is recommended, as in "around the third second she lowers her hand…".

The second is the setting pin, which closes the prompt. Its job is location continuity, keeping the scene the same from one segment to the next. It takes this form, with the placeholder replaced by words describing the specific scene:

```
"in the same exact setting throughout — <scene tokens>"
```

The excluded part is a state-lock block, a separate passage meant to fix the state of props. The reference says not to add one, because the action line already constrains props through what it mentions and what it leaves out. In its example, an action saying "she bites the crystal" means the crystal is present, while "mouth empty" means it is gone.

That reasoning has a limit. The same file warns that when the desired state conflicts with the reference image, the image wins. For a significant state change that the image contradicts, its remedy is a state-matched reference image for that segment, generated with nano-banana-2.